While logging incoming traffic, Leila notices that one client of her Model Context Protocol (MCP) invoicing server sends this on each request:

```json
{
  "_meta": {
    "io.modelcontextprotocol/clientCapabilities": {
      "elicitation": {}
    }
  }
}
```

She wants to send the user to a payment page and guesses that empty braces mean anything goes.

The braces mean something narrower. Elicitation is how an MCP server asks the user for information through the client, in form mode or URL mode. Under the 2026-07-28 specification, a client that declares the `elicitation` capability MUST support at least one of `form` and `url`, and for backwards compatibility an empty object is equivalent to `{ "form": {} }`, which is form mode only.

Servers MUST NOT send elicitation requests in a mode the client does not support. Leila therefore cannot send this client a URL mode request, and she cannot collect payment credentials by form either.